**Q: I've always keyed permissions on the `sub` claim of a JWT. Is that how my authorization server should tell agents apart when a self-hosted Claude Managed Agents deployment sends a grant?**

Not here. In a workload authorization grant, the JWT that the deployment signs and trades for an MCP server access token, `sub` can change, so don't go by it. A claim that several agents share is also unsuitable.

Identify the agent by `iss` and `agent_id` taken together. That pair must name an agent that the deployment's operator listed for you. The deployment's users create agents, so check the pair against the operator's list on each request rather than accepting any agent with a correctly signed grant.